Working AWS credentials in `~/.aws/credentials` or on an EC2 instance do not guarantee that requests to Claude Platform on AWS get SigV4 (AWS Signature Version 4) signatures. The default AWS credential provider chain that finds them is the fifth and last source the beta SDK client checks. One step earlier sits an environment variable that holds an API key. If it is set and the code passes no credentials when creating the client, requests carry `Authorization: Bearer` instead. That variable is `ANTHROPIC_AWS_API_KEY`.